# True or false: existing agreements and EFS bucket attachment

Test these statements about Enterprise Frontier Safeguards (EFS, in beta) and customer-owned storage, the option that keeps Sealed Safety Data in a Google Cloud Storage bucket in your own account.

**1. An Admin API attach leaves a Legacy Zero Data Retention (ZDR) workspace on Legacy ZDR.**
False. Attaching the bucket moves that workspace to EFS.

**2. If a workspace can't make that move, the bucket is unusable.**
False. When the failed request's `message` says that the workspace can't move to your own storage, you create a workspace with the bucket attached from the start.

**3. A workspace created that way uses EFS although the organization has Legacy ZDR.**
True.

**4. Creation needs its own storage settings format.**
False. Create Workspace takes the same `inference_data_privacy` settings as an attach. Java and PHP write the name as `inferenceDataPrivacy`, while C# and Go write `InferenceDataPrivacy`.

**5. `workspace_created_incomplete` tells you to try the create request again.**
False. The workspace exists at that point, so the request must not go out again.

**6. `baa_confirmation_required` is resolved in the Claude Console.**
True. The attach returns this value in `error.details.error_code` when the organization has a Business Associate Agreement (BAA). You turn on EFS in the Claude Console and select the checkbox about protected health information.

**7. An attach that fails with `baa_confirmation_required` leaves the workspace as it was.**
True, unless the error's `message` lists changes that were saved.